**How do I stop my TypeScript agent from reading local Claude settings?**

*My Node service uses `@anthropic-ai/claude-agent-sdk`, and it keeps loading my `.claude/settings.json` and CLAUDE.md. I'd like a clean run. What's the switch?*

Set `settingSources` to an empty array in the options. In the TypeScript Claude Agent SDK, that option controls which filesystem settings get loaded, and `[]` runs the agent isolated from them:

```typescript
import { query } from "@anthropic-ai/claude-agent-sdk";

const result = query({
  prompt: "Hello",
  options: {
    settingSources: []
  }
});
```

Dropping the option does the opposite: user, project, and local settings all load. Be aware that `settingSources` doesn't govern every input. Certain inputs fall outside its control, and the SDK still reads those when the value is `[]`.